Two placements exist for instructions that apply to only one Claude model in a shared conversation with preserved thinking. If the route changes models in the middle of a tool loop, write every model's instructions into the common `system` prompt and label each set, because Claude Sonnet 5.5 can ignore system messages added at that point. Otherwise, add the instructions after the existing history and state that they replace the previous model's. That addition, also used for any other mid-conversation change, is an appended `role: "system"` message.